At a small biotech startup, the head of discovery has a long list of candidate targets for one disease and funding to pursue only a few. He needs a systematic way to rank them using public evidence rather than the team's hunches.

The Open Targets Platform is built for that kind of decision. According to the Open Targets listing in the Claude marketplace, the platform is a comprehensive tool that supports systematic identification and prioritisation of potential therapeutic drug targets. It does this by integrating publicly available datasets to build and score target-disease associations, meaning links between a potential drug target and a disease. Because the associations carry scores, they can inform which candidates come first. He can reach the platform's data and analyses from Claude through the Open Targets connector, an MCP added from its marketplace page with "Add to Claude".